**Q: Is there an API call that gives me a list of the Claude projects in our organization, and what order do they come back in?**

Yes. The Compliance API's List projects endpoint, `GET /v1/compliance/apps/projects`, lists project metadata: each project's name, identifier, timestamps, visibility and creator. It supports filtering, so you can narrow the list by creation time, update time, organization or user. Results are sorted chronologically by `created_at` in ascending order, which puts the oldest project first and the newest last. The ordering follows the creation timestamp even when you filter on `updated_at`, so a recently edited project does not move to the top or the bottom of the list.

```bash
curl https://api.anthropic.com/v1/compliance/apps/projects \
    -H 'anthropic-version: 2026-10-21' \
    -H "Authorization: Bearer $ANTHROPIC_COMPLIANCE_API_KEY"
```